**Q: I keep seeing "handles" mentioned for stateful MCP tools, but I can't find a handle type or field in the protocol. Where is it defined?**

Nowhere, because the Model Context Protocol (MCP) has no concept of a state handle. In specification version 2026-07-28, a handle is a design pattern for servers that keep state across tool calls, and the advice about it is non-normative guidance for tool design.

On the wire, a handle is an ordinary string that appears in one tool's result and then an ordinary argument in later tool calls. A cart server, for instance, might return the string `bsk_a1b2c3` from a `create_basket` tool and accept it as the `basket_id` argument of an `add_item` tool. The protocol treats that value like any other string.